**Checking the signature on an incoming Zoom webhook**

Deciding whether to accept a Zoom webhook request comes down to recomputing its signature and comparing the result with the `x-zm-signature` header. The expected value is `v0=${hash}`, where `hash` is a hexadecimal HMAC-SHA256 digest made with the key `process.env.ZOOM_VERIFICATION_TOKEN`. The signed text joins `v0`, the request's timestamp header and `JSON.stringify(req.body)`. Any request whose header differs is not accepted. The Zoom plugin's build-zoom-team-chat-app skill, in Anthropic's knowledge-work-plugins repository, writes this as the function `verifyWebhook`.

```javascript
function verifyWebhook(req) {
  const message = `v0:${req.headers['x-zm-request-timestamp']}:${JSON.stringify(req.body)}`;
  const hash = crypto.createHmac('sha256', process.env.ZOOM_VERIFICATION_TOKEN)
    .update(message)
    .digest('hex');
  return req.headers['x-zm-signature'] === `v0=${hash}`;
}
```